**Onboarding note: the two caching request shapes our Claude services send**

Welcome aboard. Our services call Claude Opus 5.6 through the Messages API with prompt caching, which stores a prompt prefix up to a marker called a breakpoint and reuses it on later calls.

Plain chat endpoints use automatic caching. In the Python SDK it takes one keyword argument, with strings left as strings:

```python
response = anthropic.Anthropic().messages.create(
    model="claude-opus-5-6",
    max_tokens=1024,
    cache_control={"type": "ephemeral"},
    system="You are a helpful assistant that remembers our conversation.",
    messages=[
        {"role": "user", "content": "My order has not arrived."},
        {"role": "assistant", "content": "When did you place it?"},
        {"role": "user", "content": "Last Tuesday."},
    ],
)
```

The API sets the breakpoint on whichever cacheable block comes last in each request. As turns accumulate it advances without help, so please do not write code that relocates markers.

Endpoints with a stable system prompt add an explicit breakpoint, a `cache_control` placed on one content block. The marker covers the system prompt, and the top-level field covers the conversation:

```json
{
  "model": "claude-opus-5-6",
  "max_tokens": 1024,
  "cache_control": { "type": "ephemeral" },
  "system": [
    {
      "type": "text",
      "text": "You are a helpful assistant.",
      "cache_control": { "type": "ephemeral" }
    }
  ],
  "messages": [{ "role": "user", "content": "What are the key terms?" }]
}
```

Choose explicit breakpoints when prompt parts change at different rates and deserve separate caching, or when you must decide precisely which content is cached.

Neither shape above can go to Amazon Bedrock (`bedrock-runtime`) unchanged. It is the one platform that returns a 400 error for a top-level `cache_control`, so requests bound for it drop that field and rely on block-level breakpoints alone.